One change to a Claude Managed Agents (beta) environment cannot be undone yet leaves running work alone. Picture a team replacing an old web development container template with a new one while several sessions are still busy. The old template becomes read-only, those sessions carry on, and no new session can point to it. Since there is no way back from this terminal state, the replacement should be ready first. The operation is archive, sent as `POST /v1/environments/{id}/archive`.